**The comp-analysis skill in Anthropic's HR plugin**

Anthropic's GitHub repository anthropics/knowledge-work-plugins contains an HR plugin named `human-resources`. It is a people operations plugin designed primarily for Cowork, Anthropic's agentic desktop application, and it also works in Claude Code. One of its skills, comp-analysis, analyzes compensation through benchmarking, band placement and equity modeling. It helps benchmark pay against market data for hiring, retention and equity planning.

A user invokes the skill with a slash command:

```
/comp-analysis $ARGUMENTS
```

The argument hint is `<role, level, or dataset>`. The skill's description also lists trigger phrases: "what should we pay a [role]", "is this offer competitive" and "model this equity grant". Uploading comp data to find outliers and retention risks is listed as a trigger as well.

Three kinds of input are accepted. The first is a single-role analysis, such as "What should we pay a Senior Software Engineer in SF?" The second is uploaded comp data, given as a CSV or as pasted comp bands. The third is an equity modeling request, for example "Model a refresh grant of 10K shares over 4 years at a $50 stock price."

The skill's framework treats total compensation as four components. Base salary is cash compensation. Equity covers RSUs (restricted stock units), stock options or other equity. Bonus covers the annual target bonus and the signing bonus. Benefits cover health, retirement and perks, and the skill notes that they are harder to quantify.

Among its tips, the skill tells users to keep compensation data confidential because it is sensitive. It states: "Results stay in your conversation."